**Four kinds of ceiling on Claude Models on Google Cloud (Anthropic managed)**

An application on Claude Models on Google Cloud (Anthropic managed), the Anthropic-run Claude API reached through a Google Cloud project, works under several independent constraints. Each one governs a different quantity.

*The context window* is a per-model limit. A Claude model has the same context window size on this offering as on the Claude API, so the per-model figures for the Claude API apply without adjustment.

*Rate limits* concern throughput. Anthropic manages them, even though Google Cloud handles access and billing. An organization views its limits in the Claude Console at `platform.claude.com/spending/rate-limits`, or reads them programmatically through the Rate Limits API, whose endpoints use the base URL without the workspace.

*Ramp limits* concern growth. They apply alongside rate limits and cap how fast an Anthropic organization's token usage on a particular model can increase. A traffic plan therefore has to consider how steeply usage climbs as well as how high it goes.

*Spend ceilings* concern money, and they come in two forms with different outcomes. The Start, Build, and Scale usage tiers each carry a monthly spend cap. When an organization reaches it, API usage pauses until the next month unless higher limits are requested and granted. An organization can also set lower limits of its own, and at one of those, requests return the spend limit error.